The `ce-user-management-2026-07-13` beta header applies to part of Claude Enterprise user management in the Admin API, which is in beta. Group requests and custom-role requests must carry it:

```
anthropic-beta: ce-user-management-2026-07-13
```

Member and invite requests take no beta header. Separately, an Admin API key that holds the `read:org_audit` scope can also call every user-management `GET` endpoint.